# Retrospective: four corrections to our Claude Platform on AWS migration plan

This review covers an example team's first draft for moving from a first-party Claude API organization to Claude Platform on AWS, the Anthropic-operated Claude API that is reached and billed through an AWS account.

**The draft asked Anthropic to convert our organization.** That path does not exist. An existing Anthropic organization cannot be turned into a Claude Platform on AWS organization in place. We rewrote the plan as a cutover to a new organization, and its first task became signing up in the AWS Console.

**Acceptance of the private offer was left undated.** A private offer's discount starts when the offer is accepted and does not reach back to earlier usage. For a move that involves such an offer, sign-up should be finished before acceptance, so we fixed that order in the schedule. A team holding an Amazon Bedrock private offer has an earlier step: contact the Anthropic or AWS account representative before signing up, so that the first request is already discounted.

**All traffic was to switch in one night.** The two organizations are independent and can both serve requests, so we replaced the single switch with workload-by-workload moves. The draft also assumed our familiar rate limits. A new organization is placed on the Start tier, so we added a limits check ahead of production traffic, plus a request for higher limits in the Claude Console.

**The budget showed one bill.** During the overlap there are two. The old organization keeps its current billing, while the new one is charged through AWS Marketplace in Claude Consumption Units rather than prepaid credits. Spend limits for the new organization are set in the Claude Console.